A small team runs a web-based invoicing service for freelancers. Customers keep exporting spreadsheets and uploading them to Claude, and several have asked whether Claude could talk to the service itself. The product lives entirely in the cloud, with nothing installed on customers' computers.

The team should build a remote MCP server. The Model Context Protocol (MCP) is an open standard created by Anthropic for AI applications to connect with tools and data sources, and its servers come in two types. A remote server is hosted on the internet and suits web services and cloud applications, which describes the invoicing product. A local server, by contrast, runs on the user's device and suits desktop integrations and local tools. Customers who add the remote server to Claude see it as a connector. For hosting, Cloudflare offers support with OAuth.